`axt-verify checkpoint` and `axt-verify events FILE` are two narrower commands in Anthropic's verifier for the beta Access Transparency transparency log. The first performs only the checkpoint and append-only steps: it verifies the latest signed checkpoint and proves that the log only grew. The second verifies events you already hold, such as an auditor's sample or your own export, by proving that each event in the file is still committed in the log under the current checkpoint. `events FILE` neither reads the Activity Feed nor touches the state file.